An engineering manager gets a request from a team member who wants to let Claude run jobs on the company's Modal account. Before approving, he has two questions: how far can Claude reach, and who pays for the computing time?

The Modal connector's listing in the Claude marketplace answers both. Everything Claude does through the connector is scoped to the Modal workspace and environments that the user authorizes when signing in. Usage is billed to that same workspace.

In practice, the sign-in step is where the decision gets made. The team member chooses which workspace and environments to authorize, and that choice sets Claude's reach. When Claude then runs code on GPUs or CPUs or starts a Sandbox, the usage appears as a charge to the authorized workspace.